During a final check, a drug safety physician suspected the draft protocol said nothing about what happens if a participant becomes pregnant. He compared it against FDA-Clinical-Protocol-Template.md in the clinical-trial-protocol skill of Anthropic's anthropics/healthcare repository, where Section 8.3 covers adverse events (AE) and serious adverse events (SAE) in nine subsections:

- 8.3.1 Definition of Adverse Events (AE)
- 8.3.2 Definition of Serious Adverse Events (SAE)
- 8.3.3 Classification of an Adverse Event
- 8.3.4 Time Period and Frequency for Event Assessment and Follow-Up
- 8.3.5 Adverse Event Reporting
- 8.3.6 Serious Adverse Event Reporting
- 8.3.7 Reporting Events to Participants
- 8.3.8 Events of Special Interest
- 8.3.9 Reporting of Pregnancy

The gap was 8.3.9. The template asks that all sections be incorporated in order, so he must either write it or include it marked as not applicable.